The `cold-start-interview` skill of the `regulatory-legal` plugin (anthropics/claude-for-legal) limits what Claude may draw on during setup. It tells Claude not to read the user's home-directory `~/CLAUDE.md`, `~/user.md` or other personal memory to pre-populate the interview. In the skill's words, "The only inputs are the user's typed answers and documents they point at or paste in."